Before writing a troubleshooting card for her on-call teammates, a developer at a parcel-locker company wants a complete list of ways the automatic check on their courier-instructions plugin can break down.

The Plugins API on Claude Platform keeps that list short. A plugin version's `content_scan` object with `status` set to `errored` carries one of four `reason` values:

- `scan_invalid_archive`: the archive was refused or could not be processed.
- `scan_did_not_finish`: the scan did not finish, or its result is no longer available.
- `scan_unavailable`: the scan could not run, or its result is unavailable at the moment.
- `null`: a compliance configuration prevented the scan.

Her card needs one footnote about spelling. A request that sends the `ce-plugins-2026-09-01` beta receives these values with hyphens in place of underscores, so a teammate whose tool sends that beta sees `scan-unavailable`, for example.